**How many keys for chats, uploaded files, and Cowork transcripts?**

*Planning secrets for an export service. Also, will it pick up our API-key traffic?*

One. A Compliance Access Key, created in claude.ai and carrying `read:compliance_user_data`, reads message bodies and file contents through the Compliance API's chat, message, and file endpoints. The same key retrieves transcripts from both session families: local (on users' machines) and remote (in the cloud).

Your API-key traffic is out of reach. These endpoints serve Claude Enterprise content only. Claude Console workloads, and Claude API workloads that authenticate with an API key, don't expose prompt text or model responses through the Compliance API. The single exception is a flagged message returned by the Safety Cases API.